**Why a name-based label rule can miss files in Claude for M365**

A file saved by SharePoint, Office for Mac, or Office for the web may hold a sensitivity label's ID and not its name. If a `deny` statement in the Claude add-ins' `access_policies` key checks the name through `mip_label_name`, that file is not blocked. Matching on the ID avoids the gap, with one caveat: a parent label's ID does not extend to sublabels, so every sublabel to be covered needs its own ID in the statement. The identifier for matching by ID is `mip_label_guid`.